**We use several command-center pages from Claude for Manufacturing. Am I right that just two of them are live and the rest still come through chat?**

Yes. The Claude for Manufacturing plugin publishes two pages to the Claude artifact store and updates them in place: the Operations Command Center and the Quality Register. Every other command-center page remains what the plugin's `command-center.md` file describes, which is a page offered in the conversation together with its placement line. If a skill builds a command-center page that is not one of those two dashboards, expect to receive it in the conversation.